**In Claude Managed Agents I'm about to paste the same permission setting onto all eight built-in tools. Surely there's a shortcut?**

There is: `default_config` on the `agent_toolset_20260401` entry. Its shape is `{ "enabled": bool, "permission_policy": {...} }`, and whatever you put there covers every tool in the toolset. The permission policy decides whether calls run, wait for approval, or get evaluated by the server.

When a single tool needs different treatment, add an entry for it to `configs`, which overrides the default for that tool alone:

```json
{
  "type": "agent_toolset_20260401",
  "default_config": { "enabled": true, "permission_policy": { "type": "auto" } },
  "configs": [
    { "name": "write", "permission_policy": { "type": "always_ask" } },
    { "name": "web_fetch", "enabled": false },
    { "name": "web_search", "enabled": false }
  ]
}
```

Here `write` waits for approval, the web tools are off, and the rest follow `default_config`.